**Review comments: context-management config for a new coding agent on the Claude API**

*Change under review:* the team copied its research agent's settings for compaction, tool-result clearing and the memory tool into a new coding agent.

**1. Copied settings.** Compaction summarizes the conversation, and its `instructions` string shapes what survives. A string that works for a research agent will not work for a coding agent, even though both use the same feature. Please write a new one. The clearing thresholds and the prompt guidance about what gets written to /memories also need to be tuned for this agent.

**2. Clearing with user uploads.** Tool-result clearing drops old tool output on the assumption that it can be fetched again. This agent works from uploaded files and an ephemeral API, and neither is easy to re-fetch. For such results, choose compaction over clearing, and check how faithfully the summary preserves those specific results.

**3. Compaction in quick-fix mode.** Sessions in this mode stay well under the context window. Skip compaction there, because it is lossy and the mode has no need for the extra headroom.

**4. Memory for style preferences.** Using the memory tool, which persists notes outside the context window, is a reasonable first try for learning a user's preferences across sessions. Two standard cautions apply to this pattern. Saved preferences go stale if the user changes their mind, and what the agent saves should be checked against the PII/sensitive data policy.

*Verdict:* changes requested on items 1 to 3; item 4 is approved with the two cautions noted.